**I've been reading about ICP MCP for Claude, and I figured I could use it for pretty much anything on the Internet Computer, sending payments included. Have I got that right?**

Not on payments. The Claude marketplace listing for ICP MCP, the Internet Computer (ICP) integration, says plainly that financial transactions are unsupported. By the listing's account, you can do four things directly from a conversation with Claude: discover apps and their services, query app data, make authorized updates, and create and deploy new ICP apps. Reach is limited as well, because an app that already exists must explicitly enable agent access before Claude can work with it through ICP MCP.